**`claude -p --environment` for non-GitHub repositories**

Passing `--environment` and a `ccpool_...` ID to `claude -p` starts a Claude Code cloud session in that self-hosted environment, meaning on runners deployed in your network (public beta, Team and Enterprise plans). This is how you run a session on a repository hosted somewhere other than GitHub. Run it in a checkout of the repository while signed in to claude.ai:

```bash
claude -p "Fix the login bug" --environment ccpool_abc123 --output-format json
```

Once the session is created, a single JSON line beginning with `{"ok":true` is printed. Branches that sessions push are reviewed and merged on your git host.